**Ruff rules `T201` and `TID251` in anthropic-sdk-python**

Ruff, the linter used in the Anthropic Python SDK's repository, is configured with a short `select` list. `T201` bans `print` everywhere except `tests/`, `examples/`, `scripts/` and `bin/`. `TID251` bans `functools.lru_cache`, and code uses the `lru_cache` from `_utils` instead. Because a `noqa` for a rule that isn't selected does nothing, the repository's CLAUDE.md says not to add one.